# Life of a declined request: following one Claude Fable 5.2 call

This walkthrough traces a Claude Messages API call to `claude-fable-5-2` that opts in to the refusal fallbacks beta, with the header `anthropic-beta: server-side-fallback-2026-07-01` and the field `"fallbacks": [{"model": "claude-opus-4-8"}]`.

**Stage 1: the decline.** Claude Fable 5.2 begins its output, and a safety classifier declines mid-stream. This part is billed at normal rates.

**Stage 2: the rescue.** Still within the same call, the API runs the request on Claude Opus 4.8. That work is billed at Opus 4.8's own rates, on top of stage 1.

**Stage 3: the evidence.** The response records the outcome in four fields:

- `.model` identifies the model that produced the message.
- `.stop_reason` is `"refusal"` when the whole chain refused.
- `.content` holds a `fallback` block at the switch point. Each block stands for one model that ran and declined this turn. In this call, `from.model` points to Fable 5.2 and `to.model` to Opus 4.8.
- `.usage.iterations` holds a `fallback_message` entry, the signal for a fallback-served turn.

**Stage 4: the sticky case.** A sticky turn is one that the fallback model serves under sticky routing, and it has no `fallback` block. A monitor that searches `.content` alone overlooks it, which is why detection belongs on `usage.iterations`.

**Stage 5: the test.** With the JSON stored in `$response`, both conditions have to pass:

```bash
[ "$(echo "$response" | jq -r '.stop_reason')" != "refusal" ] && \
  echo "$response" | jq -e '[.usage.iterations[]? | select(.type == "fallback_message")] | length > 0' > /dev/null && \
  echo "fallback model served this turn"
```

The second condition catches ordinary and sticky fallback turns alike. The first excludes the outcome in which Opus 4.8 refused too.